A fiction writer hoping for varied answers and a developer hoping for the most probable phrasing want opposite things from a language model. Creative, diverse text comes from a higher setting of one parameter, which permits multiple variations in wording and, for fiction, in the answers too. Conservative, more deterministic text comes from a lower setting, although no setting makes Claude's results fully repeatable across API calls. That parameter, which controls the randomness of the model's predictions, is temperature.